**A new domain policy quietly drops an account**

Kwame, a domain administrator at a shipping company, rolled out a Group Policy listing the accounts that may log on as a service. He assumed his list would be added to what each PC already had. Afterward, users reported a Claude Desktop banner reading **A Windows security policy is blocking Claude's workspace**.

On Windows, Claude Desktop's virtual machine runs under an account in the built-in `NT VIRTUAL MACHINE\Virtual Machines` group, whose security identifier (SID) is `S-1-5-83-0`. That group needs the **Log on as a service** user right. A Group Policy that defines this right replaces the list of accounts on each device instead of adding to it, so a list without the group stops the virtual machine from starting.

The same failure occurs when a policy lists the group under **Deny log on as a service**. Kwame checks both settings. The banner appears in third-party (3P) and standard installs.